An infrastructure lead at a logistics company has a mixed estate: deployment pipelines on GitHub Actions, services on Kubernetes, and staff sign-in through Okta. Before she proposes dropping fixed Claude API keys, she needs to know whether the systems her teams already use can issue the credentials.

Workload Identity Federation for the Claude API replaces long-lived API keys with short-lived OIDC tokens from an organization's existing identity provider. Anthropic names seven that work: AWS IAM, Google Cloud, GitHub Actions, Kubernetes, Microsoft Entra ID, Okta, and SPIFFE. All three of her systems are on that list, and so are AWS IAM and Google Cloud should a team run there. Her next step is to set up issuers and federation rules in the Claude Console.